`No ingress rules were defined` is a log message from cloudflared, the tunnel agent, in an Anthropic MCP tunnel set up with manually supplied credentials. It accompanies an HTTP 500 to the caller and means cloudflared has no local target to send traffic to. The `/create-docker-mcp-tunnel` command says to confirm that both of these lines are in the cloudflared service:

```yaml
command: tunnel --no-autoupdate run --url http://localhost:8080
network_mode: "service:mcp-proxy"
```

Then run `docker compose up -d`.